Customer-managed encryption keys (CMEK) are an optional feature of Claude. Anthropic provides default encryption, and an organization can choose to enable CMEK in its place, so that certain data is encrypted with a key the organization provisioned in AWS KMS, Google Cloud KMS, or Azure Key Vault. The choice is available to eligible organizations on Enterprise plans and the Claude Platform, and it comes with limitations.